**Catch it before sending: three lint rules for Claude API thinking requests**

Some thinking-related 400s can be predicted from the request alone. This Python check runs before each call.

```python
def lint(body, betas, uses_budget_model, prefix_changed):
    problems = []
    thinking = body.get("thinking", {})
    if uses_budget_model and thinking.get("budget_tokens", 0) >= body["max_tokens"]:
        problems.append("budget_tokens must be < max_tokens")
    if ("block_binding" in thinking
            and "thinking-binding-controls-2026-08-01" not in betas):
        problems.append("block_binding needs its beta header")
    if prefix_changed:
        problems.append("history edited since last turn")
    return problems
```

**Rule 1: budget under limit.** This concerns extended thinking on Claude Opus 4.6 and earlier. A `budget_tokens` of 10000 is an error beside a `max_tokens` of 1000 and valid beside 16000. The comparison is strict, so equal values are flagged.

**Rule 2: field and header travel together.** `thinking.block_binding.prefix_mismatch_behavior` is a beta field. Without the header, the response is a 400 ending `block_binding: Extra inputs are not permitted`. Passing this rule does not settle platform support: the Claude API, Claude Platform on AWS, Bedrock and Vertex have the beta, and Foundry is unconfirmed.

**Rule 3: unchanged prefix.** `prefix_changed` is your own comparison of the system prompt, tool list and earlier messages with what you sent last turn. On Claude Fable 5.2, Mythos 5.2, Fable 5.1, Mythos 5.1, Opus 5.6, Sonnet 5.6 and Opus 5.5, a difference can make replayed thinking blocks fail as "bound to a different conversation". Run this rule ahead of `count_tokens` as well, since token counting can return that 400 too. Catching it early matters because resending the unchanged body never clears the error.